A tech lead is reviewing a pull request for a custom-designed video room on Zoom. The code asks the user for a meeting number and creates a meeting over HTTP before joining. Something looks off, and she wants a concrete test for whether the contractor built on the wrong product.

The Zoom plugin's Video SDK runbook, in Anthropic's `knowledge-work-plugins` repository, includes a wrong-path detector for telling the Video SDK apart from the REST and Meeting SDK routes. It names two signs. An implementation that asks for `meetingNumber` or uses `join_url` is not in the Video SDK flow. An implementation that creates resources via `/v2/meetings` for its join flow is on the REST/Meeting path.

The lead can search the pull request for `meetingNumber`, `join_url` and `/v2/meetings`. In the Video SDK flow, the runbook expects `client.join(topic, ...)` instead.